**Q: I run our pipelines. Does the DataRobot Agent Skills plugin only give CI/CD guidance for GitHub Actions? That's what a colleague told me.**

Your colleague's version is too narrow. The relevant skill in the DataRobot Agent Skills plugin, listed in the Claude marketplace, is `datarobot-app-framework-cicd`, and its description names three tools: GitLab, GitHub Actions, and Pulumi, with Pulumi used for infrastructure as code. The skill gives guidance for setting up CI/CD (continuous integration and delivery) pipelines for DataRobot application templates, and the listing says to use it when setting up such pipelines. A GitLab team is therefore within its stated scope as much as a GitHub Actions team is.